**My response schema was rejected for using `not`. Would a tool definition take it?**

*I've used tool calling for years and assumed tool inputs were the lenient path.*

A tool marked `strict: true` would reject it too. Claude's structured outputs include JSON outputs, where the reply follows your schema, and strict tool use, where a tool's input follows it. Both accept standard JSON Schema under one shared set of limitations, so a feature that is unsupported in one is unsupported in the other. The `not` keyword, for instance, returns a 400 error either way. Check which model you call as well, because Claude 5.5 and earlier models have some different rules and limits.